A user corrects the cost code on a Claude Enterprise chat, yet an incremental Compliance API export never picks up the new value. This can happen because the export selects chats by `updated_at`, and a tag change might not move that field. Tag edits are tracked in the Activity Feed instead. Moving a chat into or out of a project records no such entry there. The activity to watch for tag edits is `claude_chat_tags_updated`.